Lukas maintains a web app that works perfectly in his normal browser. Loaded inside Zoom, users sign in and then seem to be forgotten on the next request, and nothing in the logs reports a problem.

The Zoom plugin's zoom-apps-sdk skill (anthropics/knowledge-work-plugins) lists cookie settings among its key learnings for Zoom Apps, which are web apps that run in Zoom's embedded browser. That browser requires cookies with `SameSite=None` and `Secure=true`. Without those two attributes, sessions fail silently, so the missing error message is part of the expected symptom.

The fix for Lukas is to set both attributes on the session cookies his server sends: `SameSite=None` and `Secure=true`, not just one of them.